Each `tool_use` block that Claude sends has to be answered by a `tool_result`, including when the tool call was rejected. For that reason, and so that the model can fix its own mistake, the Rust Model Context Protocol (MCP) tutorial client reports the failure back and continues with the remaining calls instead of aborting. This handling sits in the `Err(error)` arm of the match on rmcp's `session.call_tool(params).await`, which pushes this block:

```rust
tool_results.push(json!({
    "type": "tool_result",
    "tool_use_id": id,
    "content": format!("Tool call {name} failed: {error}"),
    "is_error": true,
}));
```